**Searched my vector database for an incident ID and got a chunk that doesn't even mention it. Why?**

Semantic search, the embedding-based retrieval used in a retrieval-augmented generation (RAG) pipeline, compares meaning, so it can return sections that are semantically similar to the query without containing the identifier you typed.

Anthropic's Claude with Google Cloud's Vertex AI course shows this with the incident ID "INC-2023-Q4-011". The ID appears multiple times in the relevant parts of the document, and the wanted results were the Cybersecurity and Software Engineering sections. Semantic search returned Cybersecurity and Financial Analysis instead. Running the same query through BM25, a lexical search algorithm built on exact term matches, prioritizes the sections that actually contain the ID.